**Q: A teammate hit the thumbs-down button on a wrong answer from Claude Tag and the thread got muted. How do we get Claude back, and how do we get it to fix the answer?**

You have two ways to bring Claude back to that Slack thread. The first is the unmute command, sent inside the thread:

```text
@Claude !unmute
```

The second is to @-mention Claude in the thread with your next request, which unmutes it without a separate command.

Since you want a corrected answer, use the second route: @-mention Claude in the thread and say what was wrong with the reply. That one message asks for the correction and unmutes the thread. Keep `!unmute` on its own if you send it, because extra words turn it into an ordinary prompt.